Large MCP tool results such as database schemas can reach Claude Code without truncation thanks to an override added on April 2, 2026, in version 2.1.91. The override concerns tool result persistence, and its ceiling is 500K. It is expressed as an annotation under `_meta`, written `_meta["anthropic/maxResultSizeChars"]`.